A data engineer named Tunde spends long afternoons refactoring pipelines and is tired of clicking "yes" dozens of times an hour. He considered keeping a finger on the Enter key, which defeats the point of reviewing anything.

Auto mode in Claude Code addresses this. In this permission mode, a separate classifier model reviews actions instead of Tunde and blocks those it judges unsafe. Not every action travels the same path: Claude Code approves some outright, sends some to the classifier, and still asks the user about others, so an occasional prompt is normal.

Tunde keeps his own controls too. Any explicit ask rule or deny rule he has written continues to apply in auto mode. Auto mode is the built-in starting mode for interactive terminal and VS Code sessions, but an organization can turn it off, which Tunde should check if it is unavailable at work.